A product marketer has a release coming up and a rough Tella recording to go with it. He flubbed a few lines, the video has no title yet, and he also wants a short version and a clip that explains what changed in the product. He asks a colleague whether Claude has anything covering that list.

The colleague points him to the Tella plugin in the Claude marketplace, which connects the Tella MCP server and adds skills for editing Tella videos with Claude. Its listing names these skills: removing mistakes, auto cuts, layouts, Shorts, planning videos, launch and changelog videos, titles, callouts, transitions and camera moves. The flubbed lines fall under removing mistakes, the short version under Shorts, the missing heading under titles, and the release material under launch and changelog videos. He can find the plugin at claude.com/marketplace/plugins/tella.